An agency built a museum audio-guide app that calls Claude from an AWS account, and the museum is now taking the work in-house. The museum's developer wants that account recognized under the museum's own Anthropic organization while the agency stays attached during the handover.

The recognition in question is a linked cloud account: an AWS account, Google Cloud project, or Azure subscription that an organization has proved it administers, so that its Anthropic programs can apply there. An overlap isn't possible, because an account can be linked to only one organization at a time. Neither the agency nor the museum can make the switch alone, either. Only Anthropic can unlink an account or move it to another organization, so the handover plan needs a request to Anthropic. The guide topic "Remove access or unlink the account" explains the process.